**Switching our self-hosted Claude Managed Agents SSO to identify callers by `oid`. Someone said any non-default claim also needs `stable_subject: true`. Right?**

Not for `oid`. In an `auth.issuers` entry, `subject_claim` names the claim that identifies the caller. It defaults to `sub`, and a leading `/` makes it a JSON Pointer into nested claims. `stable_subject` applies only when that claim is something other than `sub` or `oid`.

For any other claim, the default `stable_subject: false` causes agent tokens, which the server signs when agent identity is on, to omit the `actor_sub` and `actor_iss` claims. Setting `true` is your confirmation that the provider never changes a person's value of that claim and never assigns it to someone else. The server does not check this, so confirm it with your provider first.